Working entirely from the terminal, Diego sends tasks off with `claude --cloud` and has several cloud environments on his account. There is no selector on his screen, and his last task didn't get the setup script he wanted.

For cloud sessions started from the CLI, Claude Code uses the environment picked with a slash command:

```text
/remote-env
```

With no pick, it follows a fallback order. It takes the Anthropic-hosted environment when Diego's list has one. Otherwise it takes the first environment in the list that isn't a bridge environment. A bridge environment is an entry that Remote Control registers to represent the user's own machine rather than a cloud environment, and the fallback skips it. Picking the intended environment with `/remote-env` means Diego no longer depends on the fallback.